**Main features of the Pipedrive connector for Claude?**

Its Claude marketplace listing names five key features for working with the Pipedrive CRM. The first is lookup: finding deals, contacts, organisations, activities and customer information. The second is creating and updating CRM records using natural language, and the third is keeping deals, contacts and organisations up to date. Review is the fourth, covering pipeline progress, recent activities and customer interactions. The last is adding notes and scheduling follow-up activities.